A software company is building its first Claude-based helper for the sales team. One developer proposes a single large instruction package that does everything sales-related, to avoid maintaining several small ones.

With Agent Skills, the directories built around a `SKILL.md` file, teams are encouraged to go the other way. They start with narrow, workflow-specific Skills rather than broad, multipurpose ones. As patterns emerge across the organization, related Skills are consolidated into role-based bundles.

A sales progression looks like this:

- Start: `formatting-sales-reports`, `querying-pipeline-data`, `updating-crm-records`
- Consolidate: `sales-operations`

Evaluations decide the timing. Narrow Skills should be merged into a broader one only when the consolidated Skill's evaluations confirm equivalent performance to the individual Skills it replaces. The developer builds the three small Skills now and adopts `sales-operations` once its results match theirs.